Consider 600 contracts, each read by one agent and reviewed by another: that comes to about 1,200 agents, too many for a single run. Giving every agent several contracts brings the count down. This batching is the recommended fix whenever a job with reviews of each item might exceed the 1,000-agent limit on a dynamic workflow run in Claude Managed Agents (beta).